`expires_in_seconds`, the optional expiry setting on a Claude Files API upload, follows three rules. The value is a whole number of seconds. It falls between 3,600 (1 hour) and 7,776,000 (90 days). It is fixed once the upload is done and cannot be edited afterward. The countdown starts at the upload, so `86400` ends the file's life one day after it was uploaded, whenever it was first used.